The "tool use: customer service agent" recipe in Anthropic's cookbook outlines how to connect a Claude support agent to live data through tools. With this approach, the agent can look up customer information, retrieve order details and cancel orders on the customer's behalf. The first two examples read data, and the third takes an action. The recipe is at https://platform.claude.com/cookbook/tool-use-customer-service-agent, and the aim is a more personalized and efficient customer experience.